Offline moments keep getting reported as generic API failures in a meeting-notes service written in TypeScript. The handler tests for the broad error type first and for network trouble second, and the second branch never runs.

Inheritance explains it. In the Anthropic TypeScript SDK, `APIConnectionError` is a subclass of `APIError`, so an `instanceof Anthropic.APIError` test also matches network failures. `APIConnectionError` must be checked before `APIError`. The full order for Claude API errors is `NotFoundError`, `RateLimitError`, `APIConnectionError`, then `APIError`:

```typescript
if (err instanceof Anthropic.NotFoundError) {
  // 404
} else if (err instanceof Anthropic.RateLimitError) {
  // 429
} else if (err instanceof Anthropic.APIConnectionError) {
  // network failure
} else if (err instanceof Anthropic.APIError) {
  // everything else
}
```

The Python SDK's chain lists the connection class last, so that ordering should not be copied into TypeScript.